Rating is the first thing that Anthropic does with token usage from Claude in Microsoft Foundry or Claude Platform on AWS. The tokens are valued in USD at the standard per-model, per-feature rates, identical to those in Anthropic's model pricing table. A negotiated discount, if there is one, comes second. Conversion comes after both: the remaining dollar amount is turned into Claude Consumption Units (CCUs), the marketplace billing unit, at $0.01 USD per CCU.